**Decision guide: where the opening balance comes from**

A cash forecast starts from an opening balance, the cash on hand at the start. The cash-flow-snapshot skill in Anthropic's small-business plugin directs Claude to different places for it, depending on what the owner has connected.

**NetSuite is the ledger.** The cash balance is available directly, via reports and SuiteQL, along with accounts receivable (AR), accounts payable (AP) and fixed costs.

**Xero is the ledger.** It provides bank account balances, together with aged receivables, bills and the organisation record, which covers currency and financial year.

**MYOB is the ledger.** No opening balance can come from it, because it carries no bank or cash balances. The skill describes it as read-only, limited to the AR and AP legs, with reporting that goes back three financial years. Claude pulls AR aging, payables, sales totals and standard payment terms, then asks the owner for the bank balance or takes it from a processor.

**The owner banks on Ramp.** Ramp exposes business and treasury account balances with history, so the current balance becomes a sourced figure. The skill calls this the difference between a payroll answer and a payroll guess. One caution applies to Ramp data: reimbursements pulled from it may also sit in the owner's expense tool, Expensify, and must be counted once.

**Two ledgers are connected.** Claude reads both but asks which one is the source of record and states the answer in the output. The opening balance, like the AR and AP totals, comes from that ledger alone. The second ledger is used only for detail unique to it, and no figure is summed across the pair.

**Nobody can supply a balance.** The forecast carries the heading "no opening balance — net change only".